An enablement lead at an accounting firm is planning training sessions. He knows staff use the Atlassian integration with Claude, but he cannot tell whether that happens in chat, among the developers, or inside spreadsheets and slide decks.

The beta Get Connector Usage endpoint, `GET /v1/organizations/analytics/connectors`, answers this within a single row. Every connector's row separates its activity by surface:

- `chat_metrics` covers Claude.ai.
- `claude_code_metrics` covers Claude Code.
- `cowork_metrics` covers Cowork.
- `office_metrics` covers Office Agent and is divided again into `excel`, `outlook`, `powerpoint` and `word`.

To see whether the accountants reach Atlassian from spreadsheets, he reads `office_metrics.excel` on the row named "atlassian" and compares it with `office_metrics.powerpoint`. The endpoint is available to organizations on a Claude Enterprise plan and needs an API key with the `read:analytics` scope.